**Troubleshooting: a `claude -p` or Agent SDK run has its tool calls denied**

*Symptom.* A non-interactive Claude Code run, started with `claude -p` or through the Agent SDK, is refused when it tries to edit a file or run a command.

*Cause.* A permission mode decides which actions Claude can take without asking. From Claude Code v2.1.302 onward, these runs begin in Manual mode when no permission mode is set. SDK options and settings call that mode `default`. A call that needs approval is denied unless an allow rule, a hook, a `canUseTool` callback or `--permission-prompt-tool` approves it.

*Why it may have worked earlier.* Before v2.1.302, a run that didn't fetch feature flags could start in auto mode. Runs on a third-party provider or with `DISABLE_TELEMETRY` are examples.

*Fix 1: name the calls in advance.* Allow rules list what is approved before the run begins. On the command line, pass `--allowedTools`; in the Agent SDK, set the allowed-tools option.

```bash
claude -p "run the test suite" --allowedTools "Bash(npm test)"
```

*Fix 2: start in auto mode.* A classifier model then reviews the calls, and no list is needed.

```bash
claude -p "Run the test suite and fix any failures" --permission-mode auto
```

The Python Agent SDK equivalent is:

```python
from claude_agent_sdk import ClaudeAgentOptions

options = ClaudeAgentOptions(permission_mode="auto")
```

Auto mode requires a supported model, and an organization can turn it off. When `auto` is selected but isn't available to the session, Claude Code starts in Manual mode, so in that case use the first fix.